A Claude Desktop 3P session that is under way keeps using the same connection and credentials for the inference provider, even after an administrator saves new ones. Only the model list is exempt from this rule. The rule covers the connection and credential settings of apps managed by the Enterprise Admin Console, and an update to those settings reaches the user through a relaunch instead of mid-session.